The `file` argument of `client.files.upload` accepts a three-part tuple: filename, content and content type. For a PNG going into the Claude Files API from Python, those parts are the name `"photo.png"`, the file opened in binary mode with `"rb"`, and the content type `"image/png"`.

```python
import anthropic

client = anthropic.Anthropic()

image_file = client.files.upload(
    file=("photo.png", open("photo.png", "rb"), "image/png"),
)
```

The returned `image_file.id` is what later Messages API requests reference. Files can be up to 500 MB, and the Files API is not available on Amazon Bedrock or Google Vertex AI.